**The `mcp-tunnel` Secret stays during Helm CA cleanup**

The `mcp-tunnel` Secret is one of two Kubernetes Secrets to keep when cleaning up after replacing your own certificate authority (CA), meaning a CA and key you supplied, on a Helm install of a Claude Enterprise MCP tunnel. The other is whichever Secret `certificates.caSecret` names. After the old CA is revoked, delete in each cluster the old CA's Secret, found by the name you recorded, and any unused new Secret from a repeated step.